**Defining and editing federation rules in Python**

Adding a federation rule, looking one up by ID, editing it and listing the rules are four beta operations in the Anthropic Python SDK. They share the base path /v1/organizations/federation_rules. The two writes are POST requests, including the edit, and the two reads are GET requests. Listing produces a `SyncPageCursor[BetaFederationRule]`, and the remaining three produce a single `BetaFederationRule`. All of them hang off `client.beta.organization.federation.rules`.

```python
rules = client.beta.organization.federation.rules
new_rule = rules.create(**params)
existing = rules.retrieve(federation_rule_id)
edited = rules.update(federation_rule_id, **params)
listing = rules.list(**params)
```